**Comparing the analytical components of the Allium plugin**

The Allium plugin for Claude, which queries blockchain data, includes four components that shape how an analysis is done. Two are tied to a subject area, and two are defined by the kind of task.

| Component | What it does | Scope named in the listing |
|---|---|---|
| bridge-analysis | Methodology playbook | Cross-chain bridge and messaging-protocol data |
| dex-analysis | Methodology playbook | DEX/AMM trade, liquidity and pricing data |
| allium-investigation | Investigates a question | An onchain entity, protocol, market or wallet |
| data-matching | Picks the data source | Table, metric, dashboard or realtime endpoint |

**The two playbooks.** Both bridge-analysis and dex-analysis are described as methodology playbooks for data on Allium, and they differ in what they cover. The bridge playbook names CCTP, LayerZero, Wormhole and Across, along with canonical/application bridges and general lock-and-mint flows. The DEX playbook deals with decentralized exchanges (DEX) and automated market makers (AMM). It names Uniswap, PancakeSwap, PumpSwap/Pump.fun, Orca and Pendle, the aggregators 0x and 1inch, and perp DEXs like Hyperliquid.

**The two task-defined components.** What calls for allium-investigation is the standard that the answer must meet. It is for a task that needs "a defensible analytical answer rather than a one-off lookup." The trigger for data-matching is a step in the work: it pairs an analytical question with the right Allium table, metric, dashboard or realtime endpoint. Its description calls it required when a new data source is being selected for a query or analysis.